"Roughly how many tokens does one report take?" an operations manager asks Dev, who maintains a Python script that generates three documents per run with Claude's Excel, PowerPoint and PDF Skills. Dev has only run-wide totals.

The Claude Cookbook notebook "Claude Skills for financial applications" (October 15, 2025; Anthropic Python SDK 2.0.0 or later, `claude-sonnet-5-5`) answers this in its pipeline summary. It keeps a `pipeline_tokens` dictionary holding the summed input and output tokens of all steps, adds the two values, and divides by the number of documents:

```python
print(f"Average per document: {(pipeline_tokens['input'] + pipeline_tokens['output']) // 3:,}")
```

The `//` operator is integer division, so the average prints as a whole number. The 3 is hard-coded for the pipeline's three documents: an Excel analysis, a PowerPoint summary and PDF documentation. If Dev adds a fourth document, he has to change the divisor.